The cap on tool results saved to disk, added in Claude Code 2.1.265, is 1 GB. A tool result that Claude Code writes to a file is held to that size. When a saved file has been truncated, the preview of the result shown in the conversation says so.